A GitHub host that lives only on a private network, with no public address, can't be connected to Claude Tag. For a team that wants to hand Claude code work on its own GitHub instance, public internet reachability decides whether that is possible. The requirement applies to GitHub Enterprise Server (GHES), which Claude Tag supports when the instance can be reached from the public internet.